A customer-support automation vendor set up per-customer sandboxes so that each client pays for its own Claude calls. The container image, however, was inherited from internal development and still carries the vendor's own key in its environment.

That leftover can defeat the setup. In Linked billing, under the beta Claude Platform OAuth, the sandbox reads the customer's OAuth access token from a configuration profile, but any other credential present can take precedence over the profile. All of them should be unset. They include `ANTHROPIC_API_KEY` and `ANTHROPIC_AUTH_TOKEN`, and for Claude Code, `CLAUDE_CODE_OAUTH_TOKEN` and the `apiKeyHelper` setting.

```bash
unset ANTHROPIC_API_KEY ANTHROPIC_AUTH_TOKEN CLAUDE_CODE_OAUTH_TOKEN
```

`apiKeyHelper` is a Claude Code setting, so this command doesn't touch it, and it needs removing separately. The API key matters for cost: if a client sends it in place of the customer's token, Anthropic can bill the vendor.